**When a Claude app on Bedrock has a data residency rule, which endpoint is allowed?**

*A developer who has only ever used `global.` model IDs:* If a project comes with data residency or compliance requirements, can it keep using the global endpoint on Amazon Bedrock, or is there a different setup?

**Answer:** It has to move to regional endpoints, which Bedrock also labels CRIS. These guarantee that data is routed through specific geographic regions, while the global endpoint picks a region dynamically according to capacity. That guarantee is why regional endpoints are required for data residency and compliance requirements.

Expect a higher bill. On Claude 4.5 and later models, regional endpoints cost 10 percent more than global endpoints. That premium applies outside AWS GovCloud.